`tenantId` and `clientId` are both needed in the managed configuration entry for the local Microsoft 365 connector, the server that Claude Desktop on 3P runs on the device to call Microsoft Graph directly. If either field is missing, the app rejects the entry during configuration parsing and the connector doesn't appear in settings. To confirm the rejection, look in the app's `main.log` for a line that names the dropped entry.